`computer_20250124`, `bash_20250124` and `text_editor_20250124` came out together on February 24, 2025 as updated tool versions for the Claude API. Their header requirements were not the same:

- `computer_20250124`, the computer use tool, required the beta header `computer-use-2025-01-24`.
- `bash_20250124`, the bash tool, required no beta header.
- `text_editor_20250124`, the text editor tool, also required no beta header.